# Test plan: verifying a chat tool after its port from Text Completions

**Subject.** A Python chat tool that called `client.completions.create()` and now calls `client.messages.create()` on the `anthropic` SDK 1.x.

**Reason for a dedicated plan.** The rest of the 0.x to 1.x upgrade consists of mechanical edits. This port is the single exception, and it is a breaking change, so its behavior is checked case by case.

| # | Case | Expected result |
|---|---|---|
| 1 | The old prompt began with instructions before the first `HUMAN_PROMPT` marker | That text is sent in `system=` |
| 2 | The old prompt held a history of alternating `HUMAN_PROMPT` and `AI_PROMPT` turns | `messages` alternates `user` and `assistant` entries in the same order |
| 3 | The display code needs the string once found in `completion.completion` | It receives the joined text blocks of `message.content` |
| 4 | `message.content` includes a block whose type is not `"text"` | The join skips it |
| 5 | The live-typing mode used `stream=True` | It runs on `client.messages.stream(...)` and reads `text_stream` |
| 6 | Output hits the token limit | `stop_reason` is `"max_tokens"`, as before the port |
| 7 | Output hits a configured stop sequence | `stop_reason` is `"stop_sequence"`, as before the port |
| 8 | The reply finishes normally | `stop_reason` is `"end_turn"` and is treated as success |

Cases 3 and 4 exercise this helper:

```python
def reply_text(message):
    return "".join(b.text for b in message.content if b.type == "text")
```

Case 8 needs a new test rather than an updated one. The value `"end_turn"` is new with Messages, so branching written for Text Completions has no path for it until one is added.